**Worked example: three people at the Linked billing approval page**

Linked billing is the beta Claude Platform OAuth feature that bills an app's usage to a customer's Claude organization. Approval takes place on `auth.claude.com`, which works from the Claude account signed in to the browser and offers only organizations tied to that account. What a person sees depends on their memberships and roles.

**Dana** has the Billing role in one Claude Platform organization and also belongs to an organization that holds only a Claude subscription. The subscription-only one doesn't count, so **Select an organization** is skipped. She goes through the other three screens: **How it works**, **Set a monthly spend limit**, and the closing review with **Link and authorize**. All of them show the app's name and offer **Cancel**. Had she belonged to several Claude Platform organizations, the selection screen could have appeared even with only one linkable, listing the unlinkable ones as well.

**Ravi** belongs to an eligible organization but is neither an Admin nor a Billing member, and he holds those roles nowhere else. Approving demands one of them in the organization being linked, so the page has nothing to offer him. When he heads back to the app, it receives `access_denied`.

**Mei** belongs to no Claude Platform organization at all. She is offered **Set up Claude Platform**, creates an organization in the Claude Console, and is brought back to the approval. If she links it before setting up billing, requests billed to that organization return `user_profile_not_billable` until billing is in place.